The single Enterprise seat on new and self-serve Claude Enterprise plans includes Claude Code, the command line tool that gives access to Claude models in the terminal. No additional purchase is needed, so a member can move straight to installing it. Older Enterprise plans work differently, because only some of their seat types include Claude Code.